# Worked example: a scheduling puzzle with Claude Sonnet 5.5 extended thinking

The aim is to watch Claude Sonnet 5.5 reason in `thinking` blocks before it answers, using the Anthropic Python SDK. Install the SDK with `pip install anthropic` and set the `ANTHROPIC_API_KEY` environment variable.

Thinking on Claude Sonnet 5.5 is adaptive, so the model may skip it. The Claude Cookbook extended thinking notebook makes thinking appear reliably by combining a small constraint-satisfaction puzzle with the effort level `"xhigh"`, and this example follows it.

```python
import anthropic

client = anthropic.Anthropic()

messages = [{
    "role": "user",
    "content": "Five talks (A, B, C, D, E) must be scheduled in five consecutive slots. Constraints: A comes before C; B is not adjacent to D; E is neither first nor last; C is immediately before or after E; D comes before A. List every valid ordering and explain how you know there are no others.",
}]

count = client.messages.count_tokens(model="claude-sonnet-5-5", messages=messages)
print(count.input_tokens)

response = client.messages.create(
    model="claude-sonnet-5-5",
    max_tokens=16000,
    thinking={"type": "adaptive", "display": "summarized"},
    output_config={"effort": "xhigh"},
    messages=messages,
)

for block in response.content:
    if block.type == "thinking":
        print(block.thinking, block.signature[:50])
    elif block.type == "redacted_thinking":
        print(len(block.data))
    elif block.type == "text":
        print(block.text)
```

The `count_tokens` call takes the model and the message list, and its `input_tokens` field reports the size of the prompt. The `create` call sends the request, with `"summarized"` asking for a summary of the thinking. The loop then sorts the blocks in `response.content` by `block.type`, reading `thinking` and `signature` from a thinking block, `data` from a redacted one, and `text` from the final answer.

In the notebook's run, Claude Sonnet 5.5 returned a summarized thinking block with a signature, then an answer that listed three valid orderings: D A B E C, D A E C B and D A C E B.